**I'd love to put helpful detail in my Agent Proxy hook's block messages. Only our verified sessions will read them anyway, won't they?**

Don't count on that. A block or an answer from a request hook, the executable that the self-hosted Agent Proxy runs on requests, comes before any session is checked. Any client that can reach the proxy could receive it. That applies to the 403 body a hook writes on standard error when it exits 2, and to the full response it writes on standard output when it exits 3.

Include only what you'd give to any client able to reach the proxy. If the response repeats text from the request, such as a path, escape that text first.